**Finding out why Claude Code refused a session**

When a Claude apps gateway returns HTTP 403 to the managed settings load, Claude Code records `"gateway_rejected"`; a gateway load that failed for another reason falls under `"_OTHER"`, the value for causes without their own label. A failed policy helper run yields `"helper_failed"`, a user declining the security approval dialog for server-managed settings yields `"consent_rejected"`, and a failed fetch required by `forceRemoteSettingsRefresh` yields `"force_refresh_failed"`. These reasons appear in `error.type`, carried only by `refused` `claude_code.managed_settings_resolved` OpenTelemetry events from v2.1.274 onward. That refusal event isn't sent from interactive sessions in untrusted folders.